**Skill is marked Not reviewed. Now what?**

*New to Claude Enterprise here. I uploaded a skill, and a banner tells me the scan didn't complete. Did I fail something?*

This is a different result from a failure. **Not reviewed** means Claude's skill and plugin security scan couldn't finish, whereas a skill that fails is marked **Blocked**. You still can't use the skill in this state, because a new skill or plugin becomes usable only once its scan passes or ends in a warning.

Look at the banner for a **Retry** button. If it has one, select it and the skill is scanned again. While a scan runs, the skill shows **In review**, and scans usually take 1–2 minutes.